An event inbox, the durable list of events that triggers an always-on agent, should have only one active worker at a time, says Anthropic's guide "Building always-on agents." The worker is the service that reads the list and starts runs, the agent's periods of work. The limit prevents two runs from duplicating work or overwriting each other. For an event that shows up mid-run, the guide gives three options: push it to the next run, fold it into the current run, or interrupt and restart.